A financial advisor who wants Claude to prepare for and follow up on meetings, run a compliance pre-check, take in a prospect, review a rebalance, or produce alts and estate briefs can do all of it on live data. That data comes from the advisor's CRM, portfolio, planning and estate platforms. Within Claude for Financial Services (the anthropics/financial-services repository), the plugin that bundles these workflows is claude-for-financial-advisors.